Told to evaluate Claude Mythos 5.2 for a satellite-imagery cataloguing project, Anders skipped two documentation links because their titles named a different model, Claude Fable 5.2. Those were the pages he needed.

On Claude Platform, Claude Mythos 5.2 is covered on two pages titled after Claude Fable 5.2, and both apply to the two models. "What's New in Claude Fable 5.2" gives capabilities, API changes and availability:

`https://platform.claude.com/docs/en/models/fable-5-2/whats-new-fable-5-2.md`

"Prompting Claude Fable 5.2" gives the prompting advice:

`https://platform.claude.com/docs/en/build-with-claude/prompt-engineering/prompting-claude-fable-5-2.md`

For his evaluation, Anders reads the first page to learn what Claude Mythos 5.2 can do, what changed in the API and how the model is available. The second page comes in when he writes the prompts for his cataloguing trial.